**Which role should I request to attach an encryption key?**

*Q: I have to file an access ticket so that I can attach our customer-managed key. We have one team in the regular Claude Console and another on Claude Models on Google Cloud (Anthropic managed). Same role for both?*

File two different requests. Attaching a customer-managed key (CMEK), a key held in your own key management service, normally requires the Organization Admin role in the Claude Console. Claude Models on Google Cloud (Anthropic managed) is the exception: there you need `roles/claude.admin` in place of Organization Admin, and you reach the Claude Console through the Google Cloud console. A role isn't the only prerequisite. Your organization must also have access to customer-managed keys, through Enterprise Frontier Safeguards (in beta) or Enterprise Data Controls.